On a shared shop-floor tablet, a night-shift lead runs a breakdown diagnosis while logged in under someone else's account. He does not want a wall of structured data on the screen, and he does not want the wrong person recorded as approving anything. The `breakdown-to-next-report` skill in Anthropic's Claude for Manufacturing plugin gives Claude three rules that bear on this, all per `../../shared/replies.md`. First, a record handed to another skill is saved and summarised, never pasted as raw YAML, so the downtime record passed to `daily-production-report` shows up for him as a summary. Second, memory blocks are written where the plant's memory lives. Third, the name on an approval is asked for and never taken from the account, so Claude asks who is approving instead of using the tablet's login.